**Why session titles run on the primary model in Foundry**

On Microsoft Foundry, Claude Code's background work, including session title generation, goes to the primary model by default. Normally a Haiku-class model fills this small/fast role, but some Foundry accounts have no Haiku deployment, so Claude Code does not assume one. If your account does have Haiku deployed and you want background tasks on it, put that deployment's name in `ANTHROPIC_DEFAULT_HAIKU_MODEL`. In PowerShell, for a deployment called `claude-haiku-4-5`:

```powershell
$env:ANTHROPIC_DEFAULT_HAIKU_MODEL = "claude-haiku-4-5"
```